**IAM role removal and what must happen before it**

IAM role removal is the action that ends Anthropic's access to a retired Amazon S3 bucket in Enterprise Frontier Safeguards (EFS), a Claude Platform beta. Use whichever tool created the roles: CloudFormation, Terraform, or your own tooling, in which case you delete that bucket's IAM roles yourself. Timing matters. Wait until the delete of the bucket's storage destination has finished, or until your Anthropic account team tells you to proceed.